Sometimes a developer knows what "done" looks like and wants an agent to keep refining its work until it gets there. Claude Managed Agents (beta) supports this by letting you describe the desired end result for a session, together with how quality should be judged. The agent then self-evaluates and iterates toward that description. The platform calls this target an outcome.